Elena leads a web agency's build team. Last week she set a rule that stops Claude Code from running recursive deletes, and now it also halts the routine cleanup of build folders several times a day.

The hookify plugin from Anthropic's claude-plugins-official repository offers two fixes, in its `/hookify` command file, for blocking that seems too strict. The first is to open the rule file and change `action: block` to `action: warn`, so the message still appears but the operation is allowed. The second is to adjust the pattern to be more specific, so fewer commands match it.

Elena picks the first fix and edits the frontmatter of the rule in her project's `.claude/` folder:

```markdown
---
name: warn-dangerous-rm
enabled: true
event: bash
pattern: rm\s+-rf
action: warn
---
```

Either change takes effect on the next tool use, with no restart.